Once a cloud session drops out of `GET /v1/compliance/apps/sessions/remote`, the Claude Compliance API can no longer supply its transcript, because the session has been deleted. Asking for its messages yields the same 404 as asking with a `cse_...` ID that does not exist, or with the ID of a session in an organization outside what your key can read. A session still in `pending` status produces it too. In all of these cases the type is `not_found_error` and the message is `Remote session not found.`